Each row in a translation agency's job dashboard shows Claude's translated text. The project lead now wants the HTTP status code and response headers stored beside it, and the Go developer is considering rewriting the call with plain `net/http` to get them.

No rewrite is needed, because the Anthropic Go SDK exposes raw HTTP response data through the `option.WithResponseInto()` request option. The developer declares an `*http.Response` variable and passes its address:

```go
var response *http.Response
// params is an anthropic.MessageNewParams value
message, err := client.Messages.New(
	context.TODO(),
	params,
	option.WithResponseInto(&response),
)
if err != nil {
	panic(err)
}
fmt.Printf("%+v\n", message.Content)
fmt.Printf("Status Code: %d\n", response.StatusCode)
fmt.Printf("Headers: %+#v\n", response.Header)
```

The call still returns the parsed `message`, so the dashboard reads the translation as before and takes `response.StatusCode` and `response.Header` from the new variable.